After a successful call to Update API Key, the beta Claude API endpoint at `POST /v1/organizations/api_keys/{api_key_id}`, the caller receives a description of the key. The example 200 response gives its `id`, `name` and `status`, the timestamps `created_at` and `expires_at`, the nested objects `created_by`, `principal` and `scope`, plus `key_type`, `partial_key_hint` and `"type": "api_key"`. The API reference calls this returned object `BetaAPIKey`.